**The `outputStyle` settings field in Claude Code**

`outputStyle` is the field in a Claude Code settings file that selects an output style, the instructions for Claude's role, tone, and response format. Editing it sets a style without going through a menu:

```json
{
  "outputStyle": "Explanatory"
}
```

The value has to match the letter case of the style's name, such as `Proactive`, `Concise`, `Explanatory`, or `Learning`. The `/output-style` command differs on this point because it ignores case.